**Empty domain list rejected on a Managed Agents web tool**

*Q: I set `"allowed_domains": []` on `web_fetch`, figuring that an empty list means anything goes. Agent create failed with a 400. Why?*

An empty list is not how Claude Managed Agents expresses "no restriction". Both `allowed_domains` and `blocked_domains` need at least one entry when you supply a list, on `web_fetch` and `web_search` alike, and `[]` fails with `invalid_request_error`. Leave the field out, or send `null`:

```json
{
  "type": "agent_toolset_20260401",
  "configs": [
    { "type": "web_fetch", "name": "web_fetch", "enabled": true, "allowed_domains": null }
  ]
}
```

That removes only the tool's own filter. An environment with `limited` networking still applies its `allowed_hosts`, and organization domain restrictions set in the Console still apply.